The builder of a podcast production tool wants the tokens its editing agents present to last an hour, because some rendering jobs are slow. A colleague argues for the opposite, thirty seconds, so that a token goes stale almost at once.

Neither value is allowed in self-hosted Claude Managed Agents. The setting `agent_identity.token_lifetime` (environment variable `CMA_AGENT_IDENTITY__TOKEN_LIFETIME`) is the time from an agent token's `iat` (issued at) claim to its `exp` (expiry) claim. It defaults to `5m`. The maximum is `15m`, which rules out an hour. The minimum is `limits.mcp_call_timeout` plus `1m`, so thirty seconds is too short, and the floor rises when that timeout does.

The team should choose a value between those bounds. A token that the server has already sent stays valid until its own `exp`, so shortening the setting doesn't cut earlier tokens short.